A Skill directory is the folder that makes up an Agent Skill: it contains `SKILL.md` along with any bundled files. That layout maps naturally to a Git-tracked folder, which is why enterprises using Claude Platform should store Skill directories in Git. Doing so brings history tracking, code review through pull requests, and the ability to roll back.